When a series is volatile, growth is better expressed as log growth, `ln(current / previous)`. A plain comparison of a current value with a previous one uses simple growth, `(current - previous) / previous`. Growth from a beginning value to an ending value over a number of years uses CAGR, `(ending / beginning) ^ (1 / years) - 1`. The three formulas, and the judgment that the logarithmic one is better for volatile data, come from the statistical-analysis skill in Anthropic's Data Analyst plugin.